Small requests don't imply a cached prompt. On a message thread (beta, Claude Messages API), turns after the first carry just the new messages whether or not caching is in use. Caching has to be asked for, in one of two ways. You can place cache breakpoints yourself, or you can request prompt caching on every turn with a single optional top-level field, written in the Python SDK as:

```python
cache_control={"type": "ephemeral"}
```

If you do neither, nothing is cached.